**What Claude Code cloud scheduled tasks are good for**

Cloud scheduled tasks in Claude Code, formerly called routines and now in research preview, run a saved prompt on Anthropic's infrastructure whenever a trigger fires. They suit any job that is the same prompt on a recurring trigger. A dependency audit that runs each morning qualifies. So does a PR triager that starts whenever a new pull request comes in, and so does a daily scan of your Sentry tickets that works out which ones are most urgent.